**Wrapping an MCP server that runs on your own network**

Suppose your build system exposes an MCP server inside your network, and a Claude Managed Agents (beta) agent should use it. If the session runs in a self-hosted sandbox, you can write a custom tool, meaning a user-defined tool, that wraps the server and offer that tool from the sandbox itself. The component that serves custom tools from a self-hosted sandbox is the environment worker.